Two opposite integration symptoms appear in the Quick Diagnosis table of the scvi-tools troubleshooting guide in Anthropic's bio-research plugin. "Batches not mixing" has too few shared features as its likely cause, and the table advises increasing the number of highly variable genes (HVGs) and checking gene overlap. "Over-correction" is attributed to integration that is too aggressive, and the listed fix is to use the scANVI model with labels.